**Q: If an advisor only asks a stress-test question and there's no reference to compare with, the drift table gets dropped entirely. Do I have that right?**

You do. The portfolio-rebalance-review skill's drift-analysis template, in Anthropic's Claude for Financial Advisors plugin, omits the whole "Drift vs. [Reference]" part on a run that was only ever a risk or scenario question with no reference to drift against.

When the table is present, its header is:

```
| Asset Class | Target % | Current % | Drift | $ Over/Under |
```

Where the household's sleeves (its allocation categories) did not match the reference's one to one, a single line above the table explains how they were mapped. That line is otherwise omitted.